**Is the system prompt really empty if none is sent?**

With Claude Sonnet 5.6 it isn't. The API supplies a little text of its own on requests to this model, with or without a system prompt from the developer, and there is no parameter to disable it. The added text costs nothing on the bill. It does occupy part of the context window, and it is counted against a task budget if one is in use. The text is a note stating the model's approximate writing speed, the basis for its rough time estimates.